**Building a custom drag in the Claude browser toolset**

A custom drag in the Claude Messages API browser toolset is made from a pair of actions, one that presses and holds the left mouse button and one that releases it. The press happens at a viewport coordinate, supplied as a `BrowserCoordinateTarget` in the `target` field. `left_mouse_up` is the releasing half, and the pressing half is named `left_mouse_down`, whose input is:

```
BrowserLeftMouseDownInput
  target: BrowserCoordinateTarget
  tab_id: optional string or null
```